**Narrowing a usage report to certain models or products**

Every model and every product surface is included in a token usage report from Get Token Usage By Dimension unless the request narrows it. On this beta Claude API endpoint, `GET /v1/organizations/analytics/usage`, a list of up to 100 models goes in `models[]`, and a list of up to 100 product surfaces goes in `products[]`. Filtering selects what is counted, while seeing a separate value for each model takes `group_by[]=model`.

```
GET /v1/organizations/analytics/usage?starting_at=2026-04-01T00:00:00Z&products[]=<product>&group_by[]=model
```